# Briefing: Connector Categories in Anthropic's Data Analyst Plugin

**Subject.** The Data Analyst plugin in the GitHub repository anthropics/knowledge-work-plugins helps with SQL queries, data exploration, visualization, dashboards and insight generation. Its `CONNECTORS.md` file groups the tools it can connect to into categories.

**The categories.** There are four: data warehouse, notebook, product analytics and project tracker. Each one has a placeholder, a token beginning with two tildes that plugin files use in place of a product name. In the same order, they are `~~data warehouse`, `~~notebook`, `~~product analytics` and `~~project tracker`. For every category, the file gives the included MCP servers, through which tools are connected, and a list of other options.

**Two categories side by side.** The data warehouse and project tracker categories differ in how many servers they include and in the state of those servers.

| | Data warehouse | Project tracker |
|---|---|---|
| Placeholder | `~~data warehouse` | `~~project tracker` |
| Included servers | Snowflake, Databricks, BigQuery, Definite | Atlassian (Jira/Confluence) |
| Included, but MCP URL not yet configured | Snowflake, Databricks, Definite | None marked |
| Other options | Redshift, PostgreSQL, MySQL | Linear, Asana |

**A caution on the warehouse entries.** Three of the four included warehouse servers are marked as placeholder entries: the MCP URL for Snowflake, for Databricks and for Definite is not yet configured. BigQuery does not carry that mark. This sense of "placeholder", an entry that still lacks its URL, is separate from the tilde tokens that stand for a category.

**Project tracking.** A single server is included here, Atlassian (Jira/Confluence). Teams that track work in Linear or Asana will find both named as other options.